A two-person nonprofit runs a crop-disease advice service on the Claude API and has set a small budget for speed tests. Seeing the noise in a timing means running the current setup twice on the eval, the project's set of tasks scored for quality, beside the changed setup. On the full set of farmer questions, those repeats cost more than the budget holds.

The way through is a slice of the eval. The developer takes part of the questions and runs the current and changed setups on that part, interleaved in the same run, with the repeats intact. The slice buys a weaker claim: its result is a direction, not a number. The write-up can say the change looks faster on these questions, but it should not quote a figure as the speedup. The named budget covers these runs and nothing beyond them.